Students using a language-tutoring app stare at a spinner until the whole grammar explanation appears at once. The same company also has a background job that grades essays overnight. Both call the Claude API and wait for the complete response.

Streaming, which delivers the response piece by piece as it is produced, fits the tutor, because a student is watching the answer arrive. The developer should describe the benefit accurately: streaming shortens the wait people feel more than it shortens the total time. For the overnight grader, nobody is watching, so streaming is not a relevant latency lever and can be left off that job's list.

Like any latency change, streaming in the tutor is called a win only after a measurement shows the wait fell and the project's eval, its quality test, shows the answers held up.